# Comparison: four Claude products for sellers

Anthropic's Claude for sales page presents four offerings that differ mainly in where the seller works and what comes back.

| Product | Labeled beta | Works in or from | Typical work |
|---|---|---|---|
| Claude Tag | Yes | Deal channels | Deal status, call recall, mutual action plans |
| Claude for Microsoft 365 | No label | Microsoft Office 365 | Decks, models, RFP responses |
| Sales plugin | No label | Ready-made skills | Research through forecasting |
| Salesforce in Claude | Yes | A seller's book of business | Renewal prep to meeting follow-up |

**Claude Tag** acts like a shared teammate. Users tag @Claude to catch up on where deals stand, pull what the customer asked for on the last call, or draft mutual action plans. Sellers and managers work from the same context. A bigger job, such as a quarterly business review, runs in the background and can be shared in a thread.

**Claude for Microsoft 365** produces proposal decks in the team's template with editable charts, quota and comp models with real formulas, and RFP (request for proposal) responses with tracked changes. Context carries across the apps and the user's Outlook threads.

**The Sales plugin** supplies skills for account research, call prep, call summaries, competitive intelligence, pipeline review and forecasting. Teams configure them to their methodology, stages and templates, and add their own playbooks and frameworks.

**Salesforce in Claude** has 37 pre-built skills. Each action it takes lands back in Salesforce under the permissions the seller already has.